**Why the Claude tab refuses every web fetch**

If Claude can't retrieve any URL in the Claude tab of Claude Desktop on third-party (3P), the egress allowlist may be unset or empty, since in that state all Web Fetch requests are refused. The app compares each target, redirects included, with the allowlist before anything is sent. Organizations that route Web Fetch through their own MCP server see different behavior: their server sends the requests, outside the allowlist's control. The configuration key that holds the list is `allowedEgressHosts`.